A support engineer has split a product handbook into short pieces. Now he wants his program to judge which pieces are close in meaning to one another, and he can't see how code could compare two paragraphs that way.

Embeddings give him the means. An embedding is a numerical representation of a piece of text that captures its semantic meaning, and once text is expressed as numbers, different pieces can be compared mathematically. Creating them is step two of the retrieval-augmented generation (RAG) flow in the Claude Academy course "Claude with Google Cloud's Vertex AI", where the Python code is one line:

```python
embeddings = generate_embedding(chunks)
```

The `chunks` variable holds the pieces of text produced in step one, and the course's `generate_embedding` function converts each chunk into an embedding. The flow next stores those embeddings in a vector database so they can be searched.